In Anthropic's Design plugin (repository anthropics/knowledge-work-plugins), the design-critique skill asks the user for three inputs under the heading "What I Need From You". The first is the design, as a Figma URL, a screenshot or a detailed description. The second is context: what the thing is, who it is for, and whether its stage is exploration, refinement or final. The third is a focus, which is optional, with "Focus on mobile" and "Focus on the onboarding flow" given as examples.